# How Claude Code's cloud-session errors changed across versions

The same situation can produce different text on different Claude Code versions. Three version boundaries matter when interpreting errors about cloud sessions.

**v2.1.248: the `--restricted` flag.** Claude Code had no `--restricted` flag, which starts a session in restricted mode, before this version. Earlier versions reject the flag with an unknown-option error.

**v2.1.268: policy denials for commands.** Claude Code shows `Cloud sessions are disabled by your organization's policy.` when you create a cloud session from the terminal and when you submit a command that depends on cloud sessions, including `/teleport`, `/remote-env`, and `/web-setup`. Before v2.1.268, submitting one of those commands under the denial returned `Unknown command`.

**v2.1.296: denials that name a credential.** Starting, resuming, or messaging a cloud session from the shell, such as with `--cloud` or `--teleport`, can print:

```text
Cloud sessions are disabled by your organization's policy. This session is using ANTHROPIC_API_KEY, so Claude Code checked the policy for the organization that key belongs to. Cloud sessions use your claude.ai login.
```

Before v2.1.296, this case got the general form, the one ending `Contact your organization admin to enable them.`

**v2.1.296: named causes for failed policy requests.** When the request for the organization's policy fails for a shell command, the message starts with `Cloud sessions aren't available:` and states what went wrong. Before v2.1.296, these failures printed `Couldn't verify your organization's policy for cloud sessions` instead.

| Older output | Applies before |
| :- | :- |
| Unknown-option error for `--restricted` | v2.1.248 |
| `Unknown command` | v2.1.268 |
| Admin wording for a credential denial | v2.1.296 |
| `Couldn't verify` for a failed request | v2.1.296 |